A platform engineer, Tomás, is writing a Prometheus rule file and wants a warning when Claude Code cloud sessions sit unstarted on his company's machines. His draft hard-codes each namespace, and he would rather maintain one rule.

His setup is a Claude Code self-hosted environment (public beta, Team and Enterprise plans) with on-demand runners: runners execute the sessions, and an orchestrator process starts them as sessions queue. The `ClaudeOrchestratorSessionsWaiting` rule groups by `namespace`, and it needs no edit for the namespace:

```yaml
groups:
  - name: claude-code-self-hosted-on-demand-capacity
    rules:
      - alert: ClaudeOrchestratorSessionsWaiting
        expr: |
          max by (namespace) (
            claude_code_self_hosted_orchestrator_pool_pending_sessions
            and on (instance)
            max_over_time(claude_code_self_hosted_orchestrator_connected[2m]) == 1
          ) > 0
        for: 10m
        labels: {severity: warning}
```

The `pool` in the metric name refers to the environment. Tomás loads this rule only where runners are on-demand; a fixed fleet uses `ClaudeRunnersBelowFloor` instead.